**Replacing, viewing and creating tunnel resources over HTTP**

To replace a tunnel's token in MCP Tunnels, a private beta feature, send a POST to that tunnel's `rotate_token` path:

```shell
curl -X POST "https://api.anthropic.com/v1/tunnels/${TUNNEL_ID}/rotate_token" \
  -H "Authorization: Bearer $API_TOKEN" \
  -H "anthropic-version: 2023-06-01" \
  -H "anthropic-beta: mcp-tunnels-2026-02-24"
```

Seeing the token works the same way with `reveal_token` as the last path segment. Existing tunnels come back from a GET on `/v1/tunnels`, and a new one is made by POSTing an empty JSON object, `{}`, to that path. All four calls belong to the Tunnels API and need the headers shown.